**Is it `streamablehttp_client` or `streamable_http_client`?**

*My older Python MCP code imports the first spelling. Now I'm wrapping a server as custom tools for Claude Managed Agents and I keep seeing the second. Typo?*

Both names are real, and the one with the extra underscore is newer. Version 1.24 of the Python `mcp` package renamed `streamablehttp_client` to `streamable_http_client`. Python code that wraps an MCP (Model Context Protocol) server as custom tools for a Managed Agents (beta) self-hosted sandbox imports it this way:

```python
from mcp.client.streamable_http import streamable_http_client
```

This import needs `mcp` 1.24 or later, so set that minimum when you install:

```bash
pip install "anthropic[mcp]" "mcp>=1.24"
```